**I'm new to Claude Platform and experimenting with Dreams. Can I use it with Claude Fable 5.2, or is that model too recent?**

You can. Dreams gained support for Claude Fable 5.2 on November 9, 2026, the same day the model launched. Its model ID is `claude-fable-5-2`, and it is built for demanding reasoning and long-horizon agentic work.

Dreams itself is in research preview. Also remember that Claude Fable 5.2 requires 30-day data retention and isn't available under zero data retention unless Anthropic expressly authorizes it. For any other model you are considering, check the Dreams list of supported models.